The operations manager of an advisory practice has been asked which of the advisors' daily Flourish chores could be handled in Claude. He needs a short, accurate list of what an advisor would be able to do, and he wants to confirm that the tool is meant for advisors at all.

The Flourish MCP Server, offered through the Flourish Financial listing in the Claude marketplace, is aimed at financial advisors. According to that listing, it lets them securely explore client data and unlock insights directly within Claude. The listing names three activities: accessing client details, managing invitations and reviewing account information. The manager can report those three as the listing's stated scope, noting that the description is the listing's own claim about the server.